**`CLAUDE_SDK_CAN_USE_TOOL_SHADOWED` caused by `bypassPermissions`**

In the TypeScript Claude Agent SDK, the `CLAUDE_SDK_CAN_USE_TOOL_SHADOWED` warning points to `permissionMode: 'bypassPermissions'` when it begins with this text:

```
canUseTool will not be invoked: permissionMode 'bypassPermissions'
```

Calls approved by that mode don't reach the `canUseTool` callback. To check them, put the callback's checks in a `PreToolUse` hook, because the hook runs for those calls too.